"The path to an AI-native SDLC: where and how to start" is an article that Anthropic published on Claude.com on December 17, 2026. Its authors are Louis Claxton, Reshmi Krishna and Bernard Park, and it is filed under the Claude Code product. SDLC stands for software development lifecycle. The article sets out the prerequisites a team should meet and then three steps for getting started: agree on targets, find the biggest bottleneck, and fix it with one team.